`name`, `model`, `system` and `tools` are the arguments passed to `client.beta.agents.create` when defining a Claude Managed Agents (beta) agent with the Anthropic Python SDK. `model` takes a model ID such as `claude-opus-5-6`, `system` holds the system prompt, and `tools` lists the tools available to the agent. The returned object has an `id` and also a `version`.

```python
agent = client.beta.agents.create(
    name="Test Writer",
    model="claude-opus-5-6",
    system="You write unit tests for Python code.",
    tools=[
        {
            "type": "agent_toolset_20260401",
            "configs": [
                {"name": "web_search", "enabled": False},
                {"name": "web_fetch", "enabled": False},
            ],
        },
    ],
)

print(f"Agent ID: {agent.id}, version: {agent.version}")
```